A museum's digitization assistant stopped a batch of page scans halfway, and the logs show failed Claude API requests just before the stop. It runs Anthropic's sample Python loop for async tools on the Messages API, in which slow calls get a `"running"` result first and their outcome later.

The loop's client is created like this:

```python
client = anthropic.Anthropic(max_retries=10)
```

The SDK's default is 2 retries, and 10 carry the loop through a short overload. They usually take under a minute, or longer if the API says how long to wait. If the last retry fails too, or the error is one that the SDK doesn't retry, the loop ends. Its `finally` block then stops the work of every running call and ends each one with a `failed` result in `messages`. By default, then, a longer outage stops the scans, which is what the museum saw.